A data engineer is building her first Claude Code plugin and wants each project to configure it through a small file. She has found separate snippets for reading fields and checking them, but she would like one script that shows the whole job from start to finish.

Anthropic's plugin-dev toolkit, in the GitHub repository anthropics/claude-plugins-official, has such a script. Its plugin-settings skill covers `.claude/plugin-name.local.md` files, which are markdown files with YAML frontmatter, the block of fields between two `---` lines. The skill's reference `parsing-techniques.md` closes with a complete example in bash that reads one of these files. According to the reference, the script "provides robust settings handling with defaults, validation, and error recovery." She can open it at `plugins/plugin-dev/skills/plugin-settings/references/parsing-techniques.md` and see how the sample fields `enabled`, `mode` and `max_size` are loaded, checked and used.